One variable and one job are all it takes to get Claude running in a GitLab pipeline on the Claude API. The variable is `ANTHROPIC_API_KEY`, created under **Settings** → **CI/CD** → **Variables** with masking turned on and protection added where needed. The job is a minimal Claude job written into `.gitlab-ci.yml`. Together these two steps form the quick setup of Claude Code for GitLab CI/CD, an integration in beta.